With `/claude-api`, Claude can update a project's prompts for Claude Sonnet 5.6. The suggested wording limits the fixes to behavior that the developer confirms:

```text
/claude-api update this project’s prompts for claude-sonnet-5-6. Only fix behavior that I confirm.
```

The same command also serves someone starting fresh, who can ask Claude for a small app built on the model:

```text
/claude-api build a small app that uses claude-sonnet-5-6
```